Managing discounts in a Ticket Tailor box office account from Claude involves five tools. Setting one up corresponds by name to `discount_create`, changing it to `discount_update`, and removing it to `discount_delete`. For reading, there is `discount_by_id_get` alongside `discounts_get`. Event organisers get these discount tools through the Ticket Tailor plugin, which is listed in the Claude marketplace.